**Q: Which basic cursor motions work in Claude Code's vim NORMAL mode?**

With vim editor mode enabled (`/config` → Editor mode), Claude Code accepts these NORMAL mode motions in the prompt input:

- **Single steps:** `h` goes left, `j` down, `k` up and `l` right. `Space` moves right too.
- **Words:** `w` jumps to the next word, `e` to the end of the word, and `b` to the previous word.
- **Within a line:** `0` is the beginning, `$` is the end, and `^` is the first non-blank character.
- **Whole input:** `gg` goes to the beginning of the input, and `G` to the beginning of the last line.

One exception affects `j` and `k`. When the cursor sits at the beginning or end of the input and can't move further, they navigate command history.